Before downloading a plugin archive that needs command-generated headers, Claude Code displays a command and an archive URL and waits for the user to agree. For example, this shell command produces the prompt:

```bash
claude plugin install my-plugin@your-marketplace
```

The same prompt appears with `claude plugin update`, in the plugin's own `/plugin` view, and in the VS Code extension's **Manage plugins** dialog (extension version 2.1.290 or later). It returns on each single-plugin install or update made there. The command on display is the entry's `headersHelper`.